**Briefing: the PicPay plugin on the Claude marketplace**

PicPay has a listing among the plugins of the Claude marketplace, at claude.com/marketplace/plugins/picpay. The page offers an "Add to Claude" option and carries a tagline in Portuguese, "PicPay. Seu próximo banco.", which means "PicPay. Your next bank."

*What PicPay says the plugin is.* The listing's description, also in Portuguese, opens with "Integre a inteligência artificial diretamente ao core banking do PicPay." In English, this invites the reader to integrate artificial intelligence directly with PicPay's core banking.

*What PicPay says agents can do.* According to the listing, a user can let their agents carry out operations, manage "cofrinhos" (piggy banks) and check balances in real time. The same sentence attaches a condition: the user always remains in control, with approval given on their mobile phone. The original wording of that condition is "mantendo você sempre no controle com aprovação via celular."

*What the plugin contains.* The listing names 17 tools. Read by their names, they cover these subjects:

- account balance
- statements
- bill slips
- cards and card invoices
- investments
- piggy banks
- Pix
- Open Finance

The descriptive text is in Portuguese, while the tool identifiers are written in English, in lowercase with underscores, as in `balance_account_get` and `piggy_list`.